# Moving from the hosted service: what differs for environment variable credentials

Teams that know hosted Claude Managed Agents often arrive believing that environment variable credentials can't be used with self-hosted sandboxes, since the hosted guides say so. That statement is about the hosted service. A server that you run yourself, in self-hosted Claude Managed Agents, accepts these credentials on one condition: the egress gateway (`cma-egress`) is turned on. The gateway is off by default. It is the proxy that replaces the sandbox's placeholder with the real secret.

Before sending a create request to your own server, go through this checklist. The server answers a broken rule with a `400` error naming the field.

1. **Set the network type.** `networking` (`Networking` in C# and Go) needs the type `limited`.
2. **Compare the host lists.** A host in `allowed_hosts` (`allowedHosts` in Java and PHP, `AllowedHosts` in C# and Go) is acceptable only if the server's `egress.allowed_hostnames` contains it.
3. **Apply any list change.** Editing the server's list isn't enough. Run `docker compose up -d` on Docker Compose, or follow the procedure for applying a change to the settings file on Kubernetes.
4. **Send the injection location.** `injection_location` (`injectionLocation` in Java and PHP, `InjectionLocation` in C# and Go) is mandatory and has one permitted JSON value:

```json
{"header": true}
```

That value matches what the gateway can do. It writes secrets into request headers alone and leaves URLs and bodies untouched. Out of the box the single eligible header is `Authorization`. For a service that reads its key from another header, list that header alongside `Authorization` in `egress.swap_header_names`, or, on the Compose stack, in `CMA_EGRESS__SWAP_HEADER_NAMES` in `.env`.